An endpoint engineer at a manufacturer pushes every application setting to laptops through MDM and doesn't want to click through a web console. Her ticket says the field sales team must be able to install the Salesforce plugin in Claude Desktop.

Claude Desktop accepts plugin marketplaces, the sources that plugins are installed from, through managed configuration. She adds this entry to the `allowedPluginMarketplaces` key:

```json
{
  "source": "github",
  "repo": "salesforce/salesforce-skills",
  "ref": "claude-prod-ga"
}
```

Organizations that serve configuration from a bootstrap server put the same entry under the same key in the bootstrap response. With this entry the Salesforce marketplace stays **available**, and each salesperson installs the plugin once from **Plugins**. Laptops need outbound HTTPS access to `github.com`, and those on Claude Desktop versions before 20.12914.0 also need Git installed to fetch the marketplace.